**Looking beyond the first blocked step in Claude for Government**

When members of a Claude for Government organization are unable to use Claude, the first unfinished required step on the Readiness page is not the only thing for the organization owner to read. More steps can be unfinished at the same time, and every one of them comes with a stated reason. The Readiness page groups those remaining steps under the label **Also review**.